During code review, a tech lead reads a junior colleague's handler for a site where customers upload audio from their browsers. The handler turns each file into a long `data:` URI string, places it inside a JSON body and sends that on to Zoom for transcription. The lead wants to know whether this is the right way to pass the file along.

It is not, according to the Scribe runbook in the partner-built Zoom plugin for Claude. Among its quick probes for Zoom Scribe, the runbook says that for browser-uploaded files, backend forwarding should use `multipart/form-data` to Zoom, not a JSON `data:` URI wrapper. The lead asks for the handler to be rewritten so that the backend receives the browser's upload and forwards the file to Zoom as `multipart/form-data`.